**Q: It seems quicker to ask the same Claude session to score the diagnosis it just wrote. Why doesn't the On-Call Kit allow that?**

The replay protocol in Anthropic's On-Call Kit, `eval/replay.md`, says the session that produced a diagnosis never grades it, because "it believed the diagnosis when it wrote it." Grading happens in a fresh context, either a separate session or a subagent. That grader receives only three things: the blinded input (what was knowable at detection time), the diagnosis as posted, and what actually happened. It is prompted skeptically, with wording like "find the reason this grade should be lower". The grader's verdict is not the last word either, since a human confirms the final grades.